Averages tell data analyst Kwame that his document Q&A system is mediocre, but not which questions fail. He has been scrolling through console output to find them.

A per-question table solves this, and the Claude Cookbook's retrieval augmented generation (RAG) guide from July 2, 2024 builds one in Python with pandas. Each row holds a question, its three retrieval scores and whether the final answer was judged correct:

```python
df = pd.DataFrame(
    {
        "question": [item["question"] for item in eval_data],
        "retrieval_precision": precisions,
        "retrieval_recall": recalls,
        "retrieval_mrr": mrrs,
        "e2e_correct": e2e_results,
    }
)
df.to_csv("evaluation/csvs/evaluation_results_detailed.csv", index=False)
```

The lists `precisions`, `recalls` and `mrrs` (mean reciprocal rank) come from the guide's `evaluate_retrieval` function, and `e2e_results` comes from `evaluate_end_to_end`. With the CSV open, Kwame can filter for rows where recall was high but `e2e_correct` is false.